**Top-level `cache_control` (Claude API, count_tokens)**

`cache_control` is an optional parameter at the top level of the request body for `POST /v1/messages/count_tokens`, the Claude API endpoint that counts a Message's tokens without creating it. Its type is CacheControlEphemeral, and null is also accepted. When set, it automatically applies a cache_control marker to the last cacheable block in the request.